Every event callback in Oluwaseun's support agent is declared as returning `any`. A misspelled key in one returned object slipped through code review, and he wants the compiler to catch the next one.

In the TypeScript Claude Agent SDK these callbacks are hooks, and the type of a hook's return value is `HookJSONOutput`. It is a union of two shapes:

```typescript
type HookJSONOutput = AsyncHookJSONOutput | SyncHookJSONOutput;
```

`AsyncHookJSONOutput` has `async: true` and an optional numeric `asyncTimeout`. `SyncHookJSONOutput` has optional fields such as `continue`, `decision` (`"approve"` or `"block"`), `reason` and `systemMessage`. A value of either shape satisfies the union:

```typescript
const asyncResult: HookJSONOutput = { async: true };
const syncResult: HookJSONOutput = { decision: "block", reason: "Not allowed here" };
```

Oluwaseun replaces `any` with `HookJSONOutput` on the objects his hooks return.